# Worked Example: Choosing Classic Scopes for a Zoom Video Management App

Suppose a developer is building an app that uploads a training video, assembles a playlist and adds content to a video channel. The classic OAuth scopes reference in the Zoom plugin for Claude, part of Anthropic's knowledge-work-plugins repository, shows which scope (a named OAuth permission) is associated with each API.

**Step 1: upload.** The Upload file for video management API is the only one listed under `video_mgmt_file:write`.

**Step 2: see the videos.** List all videos is the single API under `video_mgmt_videos:read`.

**Step 3: build the playlist.** Create a playlist and Add playlist videos fall under `video_mgmt_playlists:write`, which also covers updating and deleting playlists and deleting playlist videos. Showing the result uses List playlists and List playlist videos, which belong to `video_mgmt_playlists:read`.

**Step 4: pick a channel.** `video_mgmt_channels:read` covers List channels and Get channel details, along with List channel permissions, List channel videos and List channel playlists.

**Step 5: change the channel.** Add channel videos and Add channel playlists sit under `video_mgmt_channels:write`. The same scope covers deleting those videos and playlists from a channel, creating, updating and deleting channels, Channel actions, and creating, updating and deleting channel permissions.

The resulting scope list:

```text
video_mgmt_file:write
video_mgmt_videos:read
video_mgmt_playlists:read
video_mgmt_playlists:write
video_mgmt_channels:read
video_mgmt_channels:write
```

These six scopes span all four Zoom Video Management families. The reference gives channels and playlists both read and write scopes, gives `video_mgmt_file` only write, and gives `video_mgmt_videos` only read. Each of the six also has an `:admin` variant, such as `video_mgmt_file:write:admin` or `video_mgmt_channels:read:admin`, associated with the same APIs as its plain form.